`metrics` in `_state.json` and `grade` in `results.jsonl` work as a pair when a `/claude-api build-eval` eval scores a Claude app on more than one quality metric. The `metrics` declaration lists metric ids and labels so the report knows which columns to draw. The runner then writes a `grade` dict on each case's row with a number for every declared id:

```json
{"precision": 1.0, "recall": 1.0, "specificity": 0.0}
```